**Our Python service is switching to a federation token. Must I configure an OAuth beta header on the client myself?**

There is nothing to configure for that header. Anthropic's Python SDK adds `anthropic-beta: oauth-2025-04-20` on its own whenever it authenticates to the Claude API with a federation token or an OAuth token, and the TypeScript SDK does the same.

The header only needs your attention in requests that you build without one of those SDKs, such as curl commands or httpx scripts. Anthropic's curl example calls `/v1/messages` with an OAuth token from the `ant` CLI and leaves the header out. If a raw HTTP call of yours answers 401, though, try adding it by hand.